**Reading `stop_reason` on `session.status_idle`**

One event, `session.status_idle`, covers three situations in Claude Managed Agents. The agent may be waiting for a `user.message` before it continues. It may be blocked until the client supplies a `user.custom_tool_result` or a `user.tool_confirmation`. Or the session may be paused because its budget cap was reached. In every case the agent has stopped working and awaits input, and the attached `stop_reason` explains why. The event is not a complete signal of pending work: with async tools, a call can wait on the client with no idle event at all.